A solar-panel installer's deployment pipeline needs to create a Claude project area for each new regional office. The engineer wiring it up has several secrets available and wants to know which ones will be accepted.

Creating these areas, called workspaces, goes through the Admin API. Its workspace endpoints accept three kinds of credential:

1. A Console Admin API key.
2. An access token with the `org:admin` scope.
3. A personal or service account key scoped to the organization.

The third kind carries the permissions of its user or service account, so it can do only what that account is allowed to do. Only organization admins can create workspaces. A key scoped to one workspace, including a workspace key, doesn't work.

If the installer used Claude Platform on AWS or Claude Models on Google Cloud (Anthropic managed), the pipeline would use that platform's own base URL and credentials instead.